**`-ExecutionPolicy Bypass` in Claude Code's PowerShell launches**

`-ExecutionPolicy Bypass` is the argument that Claude Code passes by default each time it spawns PowerShell for a tool call, a hook, or a status line command. It bypasses the execution policy at process scope, which lets `.ps1` scripts and module imports run on Windows installs left at the default Restricted policy. The bypass has a fixed limit: a `MachinePolicy` or `UserPolicy` delivered through Group Policy is never overridden by it. Claude Code omits the argument when `CLAUDE_CODE_POWERSHELL_RESPECT_EXECUTION_POLICY` is set to `1`.